An engineering manager is bringing three new hires up to speed on the Claude API. He has been writing his own check-in questions in a shared document to see whether they absorbed the material, and he would like a visible finish line. The Claude Academy course "Building with the Claude API" already includes checkpoints: it contains 8 quizzes, and that count includes the Final Assessment. The other seven cover accessing Claude with the API, prompt evaluation, prompt engineering techniques, tool use with Claude, features of Claude, Model Context Protocol, and agents and workflows. A completion badge is listed at the very end of the course, after the Final Assessment. He can send the hires to the course at academy.claude.com and have them take each quiz as they reach it.